**Switching citing on versus collecting what was cited (Go)**

Getting a cited answer out of the Claude API from retrieved passages takes one step before the call and one after it. Beforehand, the Go program marks the `search_result` block so that citations are enabled. Afterwards, it walks the response content and gathers the cited text from the text blocks. The Anthropic Go SDK gives both steps a field with the same name: the setting is `Citations` on `SearchResultBlockParam`, while the output is `Citations` on each `TextBlock`.

```go
// Before the call, inside anthropic.SearchResultBlockParam{...}:
//   Citations: anthropic.CitationsConfigParam{Enabled: anthropic.Bool(true)},

// After the call:
for _, block := range response.Content {
    switch variant := block.AsAny().(type) {
    case anthropic.TextBlock:
        fmt.Println(variant.Text)
        fmt.Printf("%+v\n", variant.Citations)
    }
}
```